A payments team wants Claude answering in its Slack incidents channel, always in the thread of the alert and with the impact stated first. The team wants that setup in a reviewed file.

The `anthropic_beta_claude_tag_slack_channel` resource in Anthropic's Terraform provider sets a channel up in Claude Tag and manages its settings. Slack's own workspace and channel IDs go in `slack`:

```hcl
resource "anthropic_beta_claude_tag_slack_channel" "incidents" {
  slack = {
    workspace_id = "T01ABCD2EFG"
    channel_id   = "C0123456789"
  }

  settings = {
    enabled = true

    instructions = <<-EOT
      Answer in the thread of the alert or report you're asked about.
      Lead with what's broken and who's affected, then the next step.
    EOT
  }
}
```

Running `terraform apply` turns Claude on there and stores the instructions. Look the channel up first, since a first apply on an existing channel clears omitted settings. The Claude Tag API is in beta, for Claude Enterprise organizations only.